**Letting Claude read a repository from Slack without changing it**

Malik's support team wants to ask Claude questions in Slack about how the product's code works. As the admin, he's happy for Claude to look at the repository, but he doesn't want a support thread to produce pushes or comments on GitHub.

Claude Tag, which is Claude in Slack, gained an access level for this in Claude Code 2.1.341 (December 9, 2026). The release added a read-only level for github.com repositories in admin settings. At that level Claude can read a repository from Slack but can't push or comment.

Malik chooses the read-only level for the repository in admin settings. A later release moved Claude Tag in Slack from beta to generally available on Team and Enterprise plans.